`has_more` is a boolean response field that shows up under both pagination schemes in the Claude API. It belongs to the `after_id` / `before_id` scheme, and some endpoints on the `page` / `next_page` scheme also return it next to `next_page`. Its presence therefore doesn't reveal which scheme an endpoint uses. Because the fields vary, each endpoint's reference page is the place to confirm the exact set.